# How to Find the Question Your Data Answers

Some projects end with solid results that do not address the question they began with. The Problem Inversion Strategies reference, part of the scientific-problem-selection skill in Anthropic's Bio-Research plugin, handles this with Strategy 3, Answer Seeking Question. Use it for end-of-project challenges of interpretation, framing or application. Set aside the thought "This doesn't answer my question" and ask "What interesting question does this answer?"

Work through the seven steps of its framework in order:

1. Write down the original question.
2. Record the data obtained, meaning what you actually found.
3. Explain why the data doesn't answer the question.
4. Identify what the data does show clearly.
5. Draft three questions that these solid findings could answer.
6. Assess which of them is most interesting.
7. Decide how to reframe the paper or project.

A steroid receptor example from lectures shows the method in use. The project asked, "What is THE receptor for this steroid?" The answer obtained was that the steroid binds multiple receptors at different affinities. That result left the original question unanswerable, because there was no single receptor to name. Inverting the problem led to a new question: how does a finite receptor pool sense infinite lipids? The answer was combinatorial sensing, in which each pattern is a unique "chord". According to the reference, this outcome was more interesting than the intended finding.